**Will prompt caching make Claude's replies shorter or different?**

*Just learning this. I want lower costs but I'm nervous that `cache_control` changes what the model writes.*

It doesn't. Prompt caching on the Claude API has no effect on output token generation. The response you receive is identical to what you would get if caching were not used.

The feature works on the input side: the API resumes from a prefix of your prompt that it has already processed, which reduces processing time and cost for prompts with consistent elements. To see its effect, look at `usage`, where `cache_creation_input_tokens` counts tokens written to the cache and `cache_read_input_tokens` counts tokens retrieved from it. Caching is not a way to cut output length, since generation proceeds as it would without it.